**Q: Claude edited my files in a direction I don't like. Any undo in the Python SDK?**

`rewind_files()` on `ClaudeSDKClient`, the Python Agent SDK (`claude-agent-sdk`) class for ongoing conversations, does this. You identify a user message by its ID, and your files are put back to the state they had at that message:

```python
async def rewind_files(self, user_message_id: str) -> None
```

Call it with `await client.rewind_files(user_message_id)`. The method depends on file checkpointing, so it requires `enable_file_checkpointing=True`. Also note that a session created with `fork_session()` doesn't carry over the original's file checkpoints, so a fork can't be rewound to one captured before the fork.